**How do I control whether a Managed Agents tool call just runs or needs sign-off? What should I pick as a general rule?**

Set `permission_policy` on each tool. In Claude Managed Agents (beta), it decides whether the server allows a call (`always_allow`), holds it for your approval (`always_ask`), or evaluates it (`auto`). In a tool's configuration it looks like this in Python:

```python
"permission_policy": {"type": "always_ask"},
```

The recommendation is `auto` for most tools. Switch a tool to `always_ask` when its changes outside the sandbox can't be undone. Do the same when end-user text you relay, or text inside a tool result, shouldn't be enough by itself to make the tool run.